The `breakdown-to-next-report` skill in Anthropic's Claude for Manufacturing plugin places safety above its own order of steps, under the heading "Safety outranks the sequence." Where a machine failure has a safety implication, Claude is to surface it first, before any diagnosis. The instruction is absolute in its wording: "Never let a diagnosis suggestion precede a safety flag."